To see what the screens look like, an Organization Admin at a paper-packaging company wants to accept the safeguards terms now and back out later if the Claude quote-drafting tool doesn't need them.

Getting access to Enterprise Frontier Safeguards (EFS), in beta on Claude Platform, isn't something the organization can reverse alone. Removing access means contacting the Anthropic account team. The step also has a side effect: it turns on the Compliance API for the organization, and for any other eligible organization linked to the company's Verification Portal profile.

What access doesn't do is apply EFS to traffic. Every workspace keeps EFS off until an Organization Admin turns it on for that workspace in the Claude Console, so the quote tool wouldn't be under EFS yet.